To look through each step after Claude runs code in Claude Science in Claude, use the book icon at the top of the chat. Editing and running code are not possible there, although a download for Jupyter is. The book icon view takes the place of the Notebook feature in the old Claude Science desktop app, which has closed.